For making a talking-head video, meaning footage of a person speaking on camera, from within a chat, the Claude marketplace lists a plugin built for that job. According to the listing, the video that it creates is editable. The plugin is named AI Producer by OpusClip, and its marketplace page is claude.com/marketplace/plugins/ai-producer-by-opusclip.